From large projects like an extension, loft conversion or renovation down to a handyman's odd job, a wide range of household work can be described to Claude to find a local UK tradesperson. Emergency callouts and repairs are covered, and so are specific faults: damp, missing tiles or a roof leak, a fuse box that keeps tripping, faulty wiring, a burst pipe, a blocked toilet or drain, no hot water, a broken boiler, or a tap that leaks or drips. All of these are examples named in the listing for the Checkatrade plugin.